Authenticating the client is only half of the key setup for an SDK worker in a Claude Managed Agents self-hosted sandbox. This Python line covers the client side:

```python
async with AsyncAnthropic(auth_token=os.environ["ANTHROPIC_ENVIRONMENT_KEY"]) as client:
    ...
```

The worker object that claims work and runs tools gets the same environment key as well, through `environment_key=` on `EnvironmentWorker`. TypeScript code sets `authToken` on the client and `environmentKey` on the worker. This applies where Console-generated environment keys are valid, which excludes Claude Platform on AWS and Claude Models on Google Cloud (Anthropic managed).